**Worked example: checking an AI summary before making a decision**

Dana owns a small landscaping company and is working through the research exercise in Claude Academy's AI Fluency for Small Businesses course. She chose licensing requirements as her topic and sent an AI a detailed prompt. The summary she received mentions a fee, a renewal deadline and a threshold.

**Flagging.** The course teaches that Discernment, the skill of judging what the AI returned, is not optional. Specific claims such as regulations, pricing data and deadlines get flagged for verification against primary sources. The exercise asks for a minimum of two claims to check against official sources, and it gives government websites, regulatory bodies and industry associations as examples. Dana marks the fee and the deadline.

**Tracing one claim.** She then takes on the stretch goal, which is to have the AI track down the original source behind one key regulatory claim. Her follow-up prompt is short:

```
Track down the original source for the renewal deadline in your summary.
```

The AI's reply does not finish the exercise. Dana opens the material herself, reads the relevant passage, and compares it with the summary to see how accurately the AI represented it. A fee or a threshold would have served equally well as the claim to trace.

**Deciding.** With her checks complete, Dana weighs the findings against what she knows about her customers and operations. The course's position is that AI accelerates research without replacing expertise, so she remains the decision-maker and applies her own business judgment to what the research turned up.